**So I attached the wrong user profile to a workspace in Terraform, and now the plan fails when I try to fix it. What are my options?**

Create a new workspace as another `anthropic_workspace` resource with the value you want, and move over to it. In the Anthropic Terraform provider, both `user_profile_id` and `external_key_id` (the customer-managed encryption key configuration) are fixed once set, and this is the route for either one.

A value that is not known until apply, such as the `id` of a resource that the same plan creates, does pass the plan. If it turns out to be different, the apply fails and the workspace stays as it is. When building the replacement, remember that a workspace and its key must have the same user profile, or both have none.